**New to Claude Code plugins. I installed one from a GitHub repo and its version looks like a random string of 12 characters. What is that?**

That's most likely a commit SHA. When neither the plugin's manifest nor its marketplace entry sets a `version` field, Claude Code derives the version from the plugin's source type. For `github`, `url`, and `git-subdir` sources it takes the source's commit SHA and shortens it to 12 characters. A `git-subdir` version additionally carries a hash of the subdirectory path. A related case is a plugin referenced by a relative path inside a Git-hosted marketplace, which gets the commit SHA of the installed directory. If either `version` field is set, Claude Code uses that value instead.